Lena is writing a Node script that pulls contact details out of documents, and so far it prints whatever comes back and crashes on bad runs. She wants good data, exhausted retries and other failures handled separately.

Structured outputs in the TypeScript Claude Agent SDK fit: she passes a JSON Schema through `outputFormat` and branches on the result message inside `try/catch`, because a single-shot `query()` throws after yielding an error result.

```typescript
import { query } from "@anthropic-ai/claude-agent-sdk";

const schema = {
  type: "object",
  properties: { name: { type: "string" }, email: { type: "string" } },
  required: ["name"]
};

try {
  for await (const msg of query({
    prompt: "Extract contact info from the document",
    options: { outputFormat: { type: "json_schema", schema } }
  })) {
    if (msg.type === "result") {
      if (msg.subtype === "success" && !msg.is_error && msg.structured_output) {
        console.log(msg.structured_output);
      } else if (msg.subtype === "error_max_structured_output_retries") {
        console.error("No valid output after retries");
      } else {
        console.error("Error, or no structured output");
      }
    }
  }
} catch (error) {
  console.log(`Session ended with an error: ${error}`);
}
```

The first branch needs all three checks, since `success` alone doesn't guarantee an answer.